Context-budget concern describes Claude Fable 5 occasionally suggesting a new session, offering to summarize and hand off, or trimming its own work in very long sessions. The most common trigger is a harness (the application running the agent) that shows the model a countdown of remaining tokens. Avoid exposing explicit counts where possible. If they must be shown, add a reassurance:

```text
You have ample context remaining. Do not stop, summarize, or suggest a new session on account of context limits. Continue the work.
```